**Two loops compared: models before 5.5 and the main loop**

The `shopping_agent_runtime` package in anthropics/commerce-agents runs the shopping agent on the Messages API, and it gives a model before 5.5 a different turn loop. The "Earlier models" part of `docs/deployment.md` compares the two.

| Aspect | Main loop | Model before 5.5 |
|---|---|---|
| Context | Appended to `messages` as a system message (profile, cart, memory facts, page, clock) | Sent as a second system block |
| End of turn | The reply's text, after the components and chips | The chips (`round_closes_turn` in `commerce_common/turn.py`) |
| Stored history | Appended in place with nothing earlier edited, so the host stores it as is | A long `messages` list is compacted |

The earlier-model loop also forces grounding reads. Its compaction gives the host a duty: when the `turn_complete` event has a nonzero `results_cleared`, the host stores the whole list again.

That compaction differs from `clear_tool_results_above_tokens`. When this setting has a value, each model call asks the API to clear old tool results from the API's own copy of a long conversation. The technique is server-side context editing, and the list the host has stored stays untouched.

Caching leaves the stored list alone as well. With `rolling_conversation_cache`, each model call has a cache breakpoint on the newest persisted message, and the runtime places it on the outgoing request only. The same call sends thinking in `thinking_mode` at `thinking_effort`.